An audiobook startup has a rule that all infrastructure lives in Terraform. Sam spends an afternoon hunting for a way to invite a colleague to the Claude organization and pull last month's usage numbers from a `.tf` file, and finds nothing.

The Anthropic Terraform provider's organization resources call the Admin API, but they cover only part of it. They manage:

- workspaces and their members
- service accounts and federation rules
- encryption keys
- OpenTelemetry destinations

Resources such as `anthropic_workspace`, `anthropic_workspace_member`, `anthropic_service_account` and `anthropic_telemetry_destination` belong to this group. The rest of the Admin API, such as Developer API keys, invites and usage reports, has to be called directly.

Sam can therefore keep the workspace and its memberships in Terraform, and handle the invite and the usage report with direct Admin API calls outside it.